An architecture practice maintains an admin page showing the history of each plugin collection: when it began, when it changed, and when it disappeared.

In Claude Enterprise these collections are plugin marketplaces, and the Compliance API Activity Feed has three events for them.

`marketplace_created` is recorded when the first upload creates the library marketplace. `marketplace_updated` has two triggers: the marketplace's default installation setting changes, or an administrator or owner starts a synchronization in claude.ai. `marketplace_deleted` is recorded when a marketplace is deleted in claude.ai along with its plugins.

The page should avoid labeling every `marketplace_updated` as a settings change, since a synchronization also causes it. On `marketplace_deleted`, no per-plugin events follow, so the developer should refresh the inventory with the Plugins API call `GET /v1/organizations/plugins`.